**Three holds compared: approval, harness review and premise probe**

Eval hill-climbing with `/claude-api hillclimb` improves a Claude-powered app by applying one change per round and re-running a fixed eval. Three different mechanisms can hold a round back, and they are easy to confuse because each sits between the proposal and the full pass.

| | Per-round approval | Harness review | Premise probe |
|---|---|---|---|
| Trigger | `approve_each_round` is set | Patch touches a path in `harness_paths` (in `_state.json`) | Change is a config lever, not prompt content |
| Who clears it | The user | The user | A one-case run |
| What is examined | Diff and one-line rationale | Diff | Whether the setting is accepted and, where exposed, echoed |

**Per-round approval** applies to any change once the option is on. Nothing runs until the user says yes. A no is booked as a reverted round, with the stated reason kept in `change.md`.

**Harness review** depends on which files the patch edits. After a listed path is modified, the next run stops for `--approve-harness`. The diff is shown to the user and the loop waits for an OK instead of proceeding unattended.

**The premise probe** concerns settings validated server-side at create or call time: a model parameter, a tool config, or `effort`. One case is run to see whether the lever is accepted. The failure it guards against is a runner that converts a config error into retries or scored zeros and burns the full set.

The holds can coincide. If a round changes `effort` in a file listed under `harness_paths`, the user's OK does not prove that the server accepts the value, so the probe still runs.